"I sent one request and got no answer about mirror alignment," reports a developer writing support chat for a telescope maker. The response held only a request to run the manual lookup.

Returning `search_result` blocks (citable retrieved content) from a custom tool takes two Claude Messages API calls. The first carries the question and the tool definition. The second resends `messages`, extended with Claude's turn and a user message holding the tool result. In this Python SDK code, `knowledge_base_tool` is the tool definition and `search_knowledge_base` returns the blocks.

```python
messages = [{"role": "user", "content": "How do I align the mirrors?"}]
response = client.messages.create(
    model="claude-opus-5", max_tokens=1024,
    tools=[knowledge_base_tool], messages=messages,
)
tool_use = next((b for b in response.content if b.type == "tool_use"), None)
if tool_use is not None:
    results = search_knowledge_base(tool_use.input["query"])
    messages.append({"role": "assistant", "content": response.content})
    messages.append({"role": "user", "content": [
        {"type": "tool_result", "tool_use_id": tool_use.id, "content": results}
    ]})
    final_response = client.messages.create(
        model="claude-opus-5", max_tokens=1024, messages=messages,
    )
```